**`guest_policy` and `reply_mode` take objects**

`guest_policy` and `reply_mode` are the object-valued settings of the Claude Tag API (beta, Claude Enterprise only).

| Setting | Java, PHP | C#, Go | Takes | Controls |
| --- | --- | --- | --- | --- |
| `guest_policy` | `guestPolicy` | `GuestPolicy` | A guest policy object | What Claude does while a Slack guest is in the channel |
| `reply_mode` | `replyMode` | `ReplyMode` | A reply mode object | How Claude takes part in the channel |

`{"type": "restrict"}` is one guest policy object.